**`mcp_server_name` in `tool_decision` events**

`mcp_server_name`, found in Claude Code's `tool_decision` events, is where an administrator looks up the names of MCP servers that Claude Desktop adds to Code tab sessions. The lookup is needed because Desktop can add servers later, after a list of permission deny rules has already been deployed. For every new Desktop server, add another deny rule to the managed settings. When writing the rule, change each space and each `.` in the server's name to `_`.